A technician at a public health lab is imaging a batch of x64 desktops for Claude Desktop with Claude for Government. She has already switched on the Virtual Machine Platform feature in Windows and wonders whether anything outside the operating system still needs attention before she boxes them up.

One item lives in the firmware. Claude Desktop runs a virtual machine on each Windows device, used by Cowork (its agentic workspace) and by Advanced file analysis in Chat. For that virtual machine to run, hardware virtualization has to be turned on in the firmware of every device. On x64 devices, the technology is Intel VT-x or AMD-V.

She adds the firmware setting to her imaging routine for each desktop. The Cowork readiness check, which verifies most virtualization requirements without an install or sign-in, helps her test the result.